Claude beta names, such as `thinking-binding-controls-2026-08-01`, identify opt-in features and are spelled identically on every platform that accepts them. Acceptance varies, since not every platform supports every beta, and so does the way the name is sent. On the Claude API, Claude Platform on AWS, Microsoft Foundry, Google Cloud and Claude in Amazon Bedrock (`bedrock-mantle` endpoints), the name travels in the `anthropic-beta` header. Amazon Bedrock's InvokeModel API is the exception and reads names from the request body.

```http
anthropic-beta: thinking-binding-controls-2026-08-01
```